`AnthropicBeta.SERVER_SIDE_FALLBACK_2026_07_01` is the Claude Java SDK constant for the beta header `server-side-fallback-2026-07-01`, which accompanies the server-side `fallbacks` parameter for refused requests. The constant lives in `com.anthropic.models.beta` and is passed to `.addBeta(...)`. It is paired with `.fallbacksDefault()` on the `MessageCreateParams.builder()` from `com.anthropic.models.beta.messages`, the one used with `client.beta().messages()`.

```java
MessageCreateParams.builder()  // beta package
    .fallbacksDefault()
    .addBeta(AnthropicBeta.SERVER_SIDE_FALLBACK_2026_07_01)
```